For the Markdown preview of a code link to render correctly in an inline review comment, the link has to follow one exact GitHub shape, as in this example:

```
https://github.com/anthropics/claude-code/blob/c21d3c10bc8e898b7ac1a2d745bdc9bc4e423afe/package.json#L10-L15
```

After the owner and repository come `blob`, the full git sha, the path of the file and the lines being cited. Claude receives this rule, with the instruction to follow it precisely, from the `/code-review` command in the code-review plugin, which is published in the anthropics/claude-plugins-official repository.